**We're shipping several skills in one Claude Code plugin. What does Anthropic's reference template recommend as best practice?**

The example-skill template in anthropics/claude-plugins-official closes with five best practices. Keep each skill focused on a single domain. Write a description that clearly indicates when the skill should activate. For complex skills, include reference materials in subdirectories, such as the `references/` folder in the template's optional layout. Test that the skill activates for the queries you expect. Avoid overlap with other skills' trigger conditions, meaning the circumstances set out in each skill's `description` field. With several skills in one plugin, that last point means comparing their descriptions so that the trigger phrases, keywords and topics of one do not duplicate those of another.